Claude Docs, the claude.ai connector that Claude Code uses for documents meant for other people, does not take every document. Anything that belongs in the codebase stays a file, and a README is the typical case. For a spec or proposal that Claude would otherwise draft in Claude Docs, naming a format gets you a file instead. Examples are `.docx` or a Markdown file in the repository.